**"Access posture" in the oncall-kit example `STACK.md`**

"Access posture" is the final heading in the fictional run1-webshop `STACK.md` of anthropics/oncall-kit, the file that maps on-call capabilities to connections. Under it, the file declares that the bindings between capabilities and connections are read-only and names any that are exceptions. For the invented web shop the exception list is empty, so the statement reads in full: "All bindings are read-only except: none."